**Decision guide: does BoardWise fit the situation?**

BoardWise, a plugin on the Claude marketplace, is an MCP (Model Context Protocol) server that gives Claude tools for state licensing-board matters. The questions below compare a person's situation with what the BoardWise listing says.

**Is the person a licensed professional with a state board matter?** That is the group BoardWise is meant for. Its listing names nurses, physicians, pharmacists, social workers and CDL (commercial driver's license) holders, and it adds that others are included.

**What kind of matter is it?** BoardWise surfaces curated resources for situations like complaints, CEU (continuing education unit) audits, consent agreements, hearing notices, and self-reports. A pharmacist who has received a hearing notice and a social worker facing a CEU audit both match examples on that list.

**Is the need for education or for legal advice?** The curated resources, like every BoardWise response, are general educational information. The listing says that they are not legal advice, so a person who needs legal advice on a consent agreement will not get it from this plugin.

**What happens to personal details?** The listing's claim is that personal and case data is not transmitted, not stored, and not sent to third parties.

**Which tools come with it?** There are four: `get_board_guidance`, `get_response_letter_guidance`, `find_relevant_guide`, and `get_resources`.